**Code review: a Python prompt builder that defeats Claude API prompt caching**

Prompt caching on the Claude API matches the exact bytes of the rendered prompt up to each `cache_control` breakpoint (the marker that ends a cached prefix). A silent invalidator is a code pattern that alters those bytes and causes cache misses. This builder contains five.

```python
system = f"Now: {datetime.now()}. User: {user.id}.\n" + BASE_PROMPT
if user.is_admin:
    system += ADMIN_SECTION
system += json.dumps(settings)
tools = build_tools(user)
```

*Line 1, the timestamp.* With `datetime.now()` in the system prompt, no two requests share a prefix. `time.time()` and JavaScript's `Date.now()` do the same damage, as do `uuid4()`, `crypto.randomUUID()` or a request ID placed early in the content.

*Line 1, the user ID.* The f-string gives every user a private prefix, so one user's cache entry cannot serve another. A session ID has the same effect.

*Lines 2 and 3.* Each combination of flags produces its own system prompt and therefore its own prefix.

*Line 4.* `json.dumps` without `sort_keys=True` is non-deterministic serialization: the same settings can come out as different bytes. Iterating over a `set` carries the same risk.

*Line 5.* Tools render at position 0, ahead of the system prompt. If the set varies by user, nothing caches across users.

Each finding has one of three remedies: move the dynamic piece after the last breakpoint, make it deterministic, or delete it when nothing depends on it. The revision uses all three.

```python
system = [{
    "type": "text",
    "text": BASE_PROMPT + json.dumps(settings, sort_keys=True),
    "cache_control": {"type": "ephemeral"},
}]
tools = SHARED_TOOLS
messages = [{"role": "user", "content": [
    {"type": "text", "text": f"Now: {datetime.now()}. Admin: {user.is_admin}.\n{question}"}
]}]
```

The settings are now sorted, the time and role follow the breakpoint, and the unused user ID is gone. `ADMIN_SECTION` can travel in the user message when it applies.